Two outside contractors at a design agency try to connect Claude Desktop to BigQuery, and Google blocks their sign-in. Ingrid, who set things up for the agency's third-party inference deployment, had picked the External user type to include them and left the app in testing.

The cause is the OAuth consent screen in Google Cloud. A project that has none needs one configured before creating the OAuth client that Claude Desktop uses for Google's remote MCP servers. It lives in the Google Cloud Console under **APIs & Services → OAuth consent screen**.

The user type matters. **Internal** is the choice when all users belong to the organization's Google Workspace organization. With **External**, every user must be added as a test user while the app is in testing, or Google blocks their sign-in. Ingrid fixes the problem by adding both contractors as test users.